**Q: I keep seeing references to an "enterprise guide to securing coding agents." What is it, and does it apply if we get Claude through AWS?**

"The enterprise guide to securing coding agents" is an article on claude.com dated November 23, 2026. It explains how security and technical leaders can understand and bound risk as they scale Claude Code. The first two chapters scope the risk, covering the requirements every AI provider should meet and four agentic risks to mitigate. The next three chapters bound the risk, covering the defensive layers available with Claude Code and how to manage and enforce those controls centrally.

The guide is written for organizations on Claude Team and Enterprise plans. It says the same principles and local controls apply if you reach Claude through a cloud provider such as AWS, Google Cloud, or Microsoft Azure.